Both `grant_required` and `authorization_check_unavailable` are values of `error.details.error_code` that concern Anthropic's approval for customer-owned storage, part of Enterprise Frontier Safeguards (EFS, in beta). The Admin API's attach request, which sets a workspace to use your bucket, returns the first with a 400 status and the second with a 503 status. Neither error changes anything. Approval matters at this step because Anthropic can give it to a whole organization or limit it to chosen workspaces.